**If I raise `drain_timeout` or `shutdown_timeout` in my Claude Enterprise MCP tunnel configs, what in the Compose file relates to them?**

Look at each service's `stop_grace_period`, which is set longer than the matching timeout. `tunnel-client` has 70s against a `drain_timeout` of 60s, and `mcp-proxy` has 35s against a `shutdown_timeout` of 30s. Keep each grace period above its timeout.

Order comes from `depends_on`: Compose stops the client before the proxy and restarts the client along with the proxy.

```yaml
  mcp-proxy:
    restart: unless-stopped
    stop_grace_period: 35s

  tunnel-client:
    depends_on:
      mcp-proxy: {condition: service_started, restart: true}
    restart: unless-stopped
    stop_grace_period: 70s
```

Both long-running services also carry the `unless-stopped` restart policy shown above.